**Spotify's AI coding figures, as given for its Code with Claude session**

Spotify's Code with Claude session, presented by Niklas Gustavsson, came with a description that reported two numbers about the company's engineering. It said that 96% of Spotify engineers coded with AI and that the frequency of pull requests (PRs) was up 60%. From those figures the description drew a conclusion about Spotify: "the constraint has moved from writing code to orchestrating it."